# Questions and answers on content blocks in the Python Agent SDK

**What does `ContentBlock` stand for?**
It is the union of every content block type in the Python Agent SDK:

```python
ContentBlock = (
    TextBlock
    | ThinkingBlock
    | ToolUseBlock
    | ToolResultBlock
    | ServerToolUseBlock
    | ServerToolResultBlock
)
```

**Which block carries plain text?**
`TextBlock` does. The dataclass declares nothing besides `text: str`.

**How is thinking represented?**
Models with thinking capability have `ThinkingBlock`, which pairs `thinking: str` with `signature: str`.

**Where are a tool's name and arguments?**
They are on `ToolUseBlock`, the block for a tool use request. `name` and `id` are strings, and `input` is typed `dict[str, Any]`.

**What comes back after the tool runs?**
The execution result is a `ToolResultBlock`. It has a required `tool_use_id` string and two optional fields, `content` (`str | list[dict[str, Any]] | None`) and `is_error` (`bool | None`), each defaulting to `None`.

**Does the tool result always contain the real output?**
No. The Claude Code CLI can move a long MCP (Model Context Protocol) tool call to the background, and the tool result for that call then holds only a placeholder. The genuine result is delivered in a `TaskNotificationMessage`, the message the SDK emits when a background task completes, fails or is stopped.

**How do I know which call a notification belongs to?**
Compare on `tool_use_id`. The field is optional on `TaskNotificationMessage` and defaults to `None`, so a handler that sees notifications from many kinds of background task should allow for a missing value before matching.